Mei built an approval workflow for a game studio: once a manager clicks approve, the team's Slack channel gets its tools for Claude. It works for most teams, but one request stops with `bundle_attachment_not_supported`, and a change to another set of tools stops with `bundle_on_call`.

Her workflow calls the Claude Tag API, a beta for organizations on a Claude Enterprise plan. The sets of tools are bundles, which hold credentials, domain entries and instructions and are attached to Slack channels or workspaces. Both codes have the same remedy: change that bundle in claude.ai instead of through the API.

The code appears in `error.details.error_code`. Mei can have the workflow check that field and, for `bundle_on_call` or `bundle_attachment_not_supported`, hand the request to an administrator who makes the change in claude.ai.